# Adding Users to RBAC Groups in the Claude API

The Claude API includes an RBAC Groups API for working with an organization's RBAC Groups. It is available to Claude Enterprise organizations only. One of its endpoints, Add RBAC Group Member, puts a single User into a single group:

```
POST /v1/organizations/rbac_groups/{rbac_group_id}/members
```

Two identifiers describe the operation, and they travel in different parts of the request. The group is named in the URL through the path parameter `rbac_group_id`, a string holding the ID of the RBAC Group. The person is named in the request body through `user_id`, a string holding the ID of the User. The path therefore says where the membership is created, and the body says who receives it.

When the call succeeds, the API answers with an `RBACGroupMember` object, which represents the link between that User and that group. The object has five fields: `type`, `created_at`, `email`, `rbac_group_id` and `user_id`. The last two identify the group and the User that are now connected.

Some groups are out of this endpoint's reach. A group provisioned by an identity provider has the source type `"scim"`, and the membership of such a group cannot be modified via the API. Add RBAC Group Member cannot place a User in one, even in a Claude Enterprise organization. Two conditions must therefore hold before the endpoint is useful: the organization is a Claude Enterprise organization, and the target group was not provisioned by an identity provider.